`advisor`, `subagents` and `workflows` are the three settings under `items.multiagent.multiagent_20261001` in the `anthropic_beta_agents` data source of the Anthropic Terraform provider. They cover consulting an advisor model, spawning session threads and starting workflow runs. Each has the same pair of read-only nested attributes:

```text
advisor
  disabled (Attributes)
  enabled (Attributes)
subagents
  disabled (Attributes)
  enabled (Attributes)
workflows
  disabled (Attributes)
  enabled (Attributes)
```

In all three cases, the nested schema for `disabled` lists no attributes of its own.